**Getting `/security-review` running in a single-branch clone**

A single-branch clone may have no tracking ref for the remote's default branch, which leaves Claude Code's `/security-review` without the `origin/HEAD` ref it diffs against. Add the branch, fetch it, and then create the ref:

```bash
git remote set-branches --add origin <branch>
git fetch origin
git remote set-head origin <default-branch>
```

Start `/security-review` again after the last step. Where `origin/<default-branch>` is already present locally, the first two commands are unnecessary and `git remote set-head origin <default-branch>` is enough.